Two clients hired the same freelance integrator to script account creation for their Zoom users, and he wonders whether one approach will fit both. The user management example doc in the rest-api skill of the partner-built Zoom plugin, found in Anthropic's knowledge-work-plugins GitHub repository, gives a reason for caution. In its list of common tasks, the entry for creating a user reads "custCreate / SSO users vary by account settings".

According to the doc, then, creating Zoom users through the REST API with custCreate, or as SSO (single sign-on) users, is not uniform across accounts. Because the account's settings affect it, the integrator should look at how each client's Zoom account is set up before reusing the first client's creation logic for the second.